To judge whether Claude routes support tickets well, a team needs numbers to compare results against, settled together with the support team ahead of rollout. Routing accuracy, rerouting rate, customer satisfaction (CSAT), and cost per ticket can describe any routing system, with or without a large language model. Consistency, adaptation speed, multilingual handling, edge cases, bias, prompt efficiency, and explainability are the standard measures when a language model such as Claude makes the decisions. Each needs a clear benchmark, threshold, or goal, and together they form the project's success criteria.